**Q: Creating a session with a budget gives me a 400 about no list price being available for the model. My main agent's model has a public price, so what's being checked?**

More than the main agent. A Claude Managed Agents (beta) session budget works by pricing consumption at public list rates, so it can only track what the platform can price. A budgeted create is rejected with that 400 error when a model with no public list price is used by any of these:

- the session's agent
- any agent in the `predefined_agents` list of `subagents` or `workflows` (`predefinedAgents` in Java and PHP, `PredefinedAgents` in C# and Go)
- the advisor set in the agent's multiagent configuration

Since your main agent's model is priced, check the models of the predefined agents and the advisor.